Code review on a C# project targeting Claude Haiku 5.5, Sonnet 4.6+, Opus 4.6+, Mythos 5/5.1/5.2 or Fable 5/5.1/5.2 should look at the last item of each `Messages` list. If it is an `AssistantMessageParam`, the Claude API answers with a 400, because none of those models supports that input. The rejected technique is called assistant prefill. The fix in the Anthropic C# SDK is to remove that final message and use `OutputConfig.Format`, the structured outputs setting.